**`row.group` on a seven-dimension daily cost query (Python)**

`row.group` carries one attribute for each dimension requested from the cost endpoint of the beta Usage and Cost Analytics API. In the Python call below, seven dimensions share a single request with daily buckets. `row.starting_at` marks the start of the row's bucket, and `row.cost.amount` is its cost.

```python
client = anthropic.Anthropic()

rows = client.beta.organization.analytics.cost.list(
    starting_at="2026-09-08T00:00:00Z",
    ending_at="2026-09-15T00:00:00Z",
    time_bucket_width="1d",
    group_by=[
        "workspace_id",
        "model",
        "service_tier",
        "context_window",
        "inference_geo",
        "cost_type",
        "token_type",
    ],
    limit=1000,
)

for row in rows:
    print(row.starting_at, row.group.model, row.group.token_type, row.cost.amount)
```